# Troubleshooting: `retries_exhausted` in a Managed Agents Session with Workflow Runs

**Applies to:** Claude Managed Agents workflow runs, in beta (header `managed-agents-2026-04-01`) on the Claude API, Claude Platform on AWS, and Claude Models on Google Cloud (Anthropic managed). A workflow run is the background execution of a program that the agent wrote to run many agents.

**Symptom:** A `session.status_idle` event arrives with the stop reason `retries_exhausted`, and your Python event loop exits without a final answer.

**Cause:** An error made the agent's turn fail. Either the retries were used up, or the error was one that cannot be retried, with a billing failure as an example. A workflow run may still be running when this event arrives.

**Why the loop exited:** A basic loop reads `event.stop_reason.type` and continues only for `requires_action`, or for `end_turn` while a run is open. It finishes on `end_turn` with no open runs, or on `session.status_terminated`. Every other reason, including `retries_exhausted`, `budget_reached`, and `refusal`, needs code of your own. A loop that prints the reason and breaks will quit even when the server is about to begin another turn.

**If the session returns to `running`:** A run has ended whose result the agent has not yet read, and the server has started a new turn by itself. You do not need to send anything. Keep the stream open and evaluate the next idle event.

**If the session remains idle:**

1. Find the `session.error` event that preceded the idle.
2. Correct the cause that it reports.
3. Send a `user.message`, or read the `result` of each run directly. A run reports its `result` in `workflow_run.status_ended`.